**Q: I figured the Claude Agent SDK has some built-in dollar ceiling per query, and that subagents are tallied separately from it. True?**

Neither is true. A query has no spend limit by default, so you have to set one. Use the query option `maxBudgetUsd` in TypeScript or `max_budget_usd` in Python, for example `maxBudgetUsd: 5` or `max_budget_usd=5.0` for a $5 cap. Unlike the subagent depth and concurrency limits, it isn't an environment variable.

The cap counts the call's own spend, and requests made by subagents are part of that total. This holds for TypeScript SDK v0.3.219 and Python SDK v0.2.127 and later (bundling Claude Code v2.1.219 or later), so upgrade from an earlier release before you depend on the cap to bound a run.